The `CLAUDE.md` guide of the Anthropic SDK for Python requires a tripwire test for anything hand-listed from generated code. A tripwire test compares such a list with its generated type and fails when they diverge. The requirement covers the fields an accumulator folds, the union members a tuple tracks, and the literals a map covers. Without a tripwire, the guide warns, a new field or variant is dropped silently.